**List Memory Versions (Claude API, beta)**

List Memory Versions is a beta endpoint of the Claude API that returns the version history of a memory store, where each version records one change to a memory held in that store. It is called with the `GET` method, and its only path parameter, `memory_store_id`, takes the ID of the store to inspect. Those IDs have the form `memstore_...`.

```
GET /v1/memory_stores/{memory_store_id}/memory_versions
```